When a person setting up Claude's two-step verification by text message clicks "Text me a code" and nothing reaches their phone, the thing to look at is the number shown above the code box. A mistyped number can be fixed during setup by entering it again, and the control for that is labeled "Use a different number." The number has to be a mobile one from a supported location that receives texts, not a landline or a calling-app number.